Two checks show that Google Workspace single sign-on (SSO) for Claude is working: a test user signing in with SSO arrives in the organization's workspace, and, where SCIM auto-provisioning was turned on, the Claude member list shows the provisioned people. Before running them, the admin decides which Organizational Units or groups should get Claude, enables the Claude SAML app for them, and saves. That assignment happens under "User access" in the app's settings in Google Admin.